**A whiteboard conversation about Claude Models on Google Cloud (Anthropic managed)**

*Two engineers are planning access for a contractor's batch service.*

**Noor:** I made a workspace called Contractor in our Google Cloud project. Where do I add the service as a workspace member?

**Felix:** You don't. On this platform you assign no workspace members or workspace roles, even in the Claude Console. Google Cloud's identity and access management, IAM, controls who can call the API in a workspace.

**Noor:** Then I'll grant an IAM role on that one workspace.

**Felix:** The grant goes on the project, so the role applies to every workspace in it. You may be thinking of Claude Platform on AWS. There, a policy names the workspace's Amazon Resource Name, the ARN, and grants or denies access to that workspace. Even on AWS, a Console session covers the whole organization, and some Console pages bypass IAM checks.

**Noor:** So what does my Contractor workspace give me?

**Felix:** It keeps the contractor's resources apart from ours. It doesn't limit who can read, use or manage them, and the same holds for our workspaces in that project.

**Noor:** The service shouldn't reach our internal resources at all.

**Felix:** Then those resources and the contractor's belong in separate Google Cloud projects. A separate project is the boundary when people or services must not reach something.

**Noor:** Does a new project join our current Anthropic organization?

**Felix:** No, each project has its own Anthropic organization. You repeat the account setup in the new project, starting from step 2, which is enabling the services.